**Q: I assumed users always have to sit through a pause while Claude condenses a long chat. That's just the cost of compaction, right?**

That pause comes with traditional compaction, where Claude writes the summary only at the moment it is needed. In the Claude Cookbook recipe "Session memory compaction," which uses the Anthropic Python SDK and `claude-sonnet-4-6`, the traditional approach took over 40 seconds to compact the example conversation, and a user would have been waiting the whole time.

Instant compaction avoids the wait. The summary, called session memory, is written in the background ahead of time. When the user triggers a compaction or the conversation reaches a hard token limit, the summary already exists and is simply swapped in. Choose instant compaction when you don't want users waiting on Claude to summarize.